**Asking about a form field in words the user can see**

"The 'Date of Birth' box on page 1" identifies a field by the label printed on the form. Claude is instructed to describe a field by its visual label in this manner whenever it asks a user for a value. Asking is one of two routes, since a name, date or email may instead be inferred from the conversation so far. This per-field choice is part of the AI-assisted approach in the PDF Viewer plugin's `/pdf-viewer:fill-form` command.